# Worked example: measuring what a shaped prompt saves

Suppose an insurance tool calls the Claude API for a verdict on each claim, and you want to know how much the wording of the request affects cost. The Claude Cookbook cost optimization guide of August 2026 ran this experiment with Anthropic's Python SDK and Opus as its default model.

**Step 1: level the field.** The guide put a nonce, a value unique to each call, at the front of the system prompt. Every variant therefore started cold, and only the prompt under test differed. `MEMO_SYSTEM` is the shared adjuster prompt.

```python
import time

def memo_system(suffix=""):
    return f"(output demo {time.time_ns()})\n\n" + MEMO_SYSTEM + suffix
```

**Step 2: hold the ceiling constant.** Both calls used `max_tokens=4096`. Lowering the ceiling is not the way to get a shorter visible answer; describing the answer's exact form, with a sample, is.

**Step 3: change only the user message.** Variant A asked for a detailed adjudication memo. Variant B, with `claim` a dictionary holding the claim's `id` and `summary`, looked like this:

```python
r = client.messages.create(
    model=MODEL,
    max_tokens=4096,
    system=memo_system(),
    messages=[{
        "role": "user",
        "content": (
            f"Claim {claim['id']}: {claim['summary']}\n\n"
            "Respond with exactly one line and nothing else:\n"
            "DECISION: <APPROVE|DENY|SUPERVISOR|FRAUD> | AMOUNT: $<n> | REASON: <≤20 words>\n"
            "Example — DECISION: APPROVE | AMOUNT: $3700 | REASON: covered collision, "
            "clean history, within authority."
        ),
    }],
)
```

**Step 4: compare.**

| Variant | Input tokens | Output tokens | Cost |
|---|---|---|---|
| Open-ended memo | 11,218 | 4,096 | $0.1585 |
| One-line shape | 11,294 | 61 | $0.0580 |

The shaped prompt came out 63% cheaper, even though its input was slightly longer.